**Q: My little command-line script creates an agent, runs a Claude Managed Agents session, and exits. It works, so is anything actually wrong?**

It works, but each run costs you twice. The agent is a persisted object, so every `agents.create()` call leaves another one behind after the script exits, and these orphaned agents accumulate. Every invocation also pays the create latency before the session can begin. The same applies to any function called per request or per cron tick.

Hoist `agents.create()` into a one-time setup step and persist the ID it returns in config, an environment variable or a database. The script then only starts sessions, shown here with the Python SDK:

```python
session = client.beta.sessions.create(
    agent=AGENT_ID,
    environment_id=ENVIRONMENT_ID,
)
```